The Analytics API key used for project tag reports must have the `read:analytics` scope, and it can't be a parent organization's key, which is unable to report by project tag. The organization's primary owner turns on the Analytics API and creates the key. Developers who call the Usage and Cost Analytics API through an SDK or the `ant` CLI need the latest version of it. Project tags are labels on claude.ai projects, and reporting by them is in beta for Claude Enterprise organizations.